**Q: I saw `allowedMarketplaces` in a teammate's Claude Code settings. That's just another name for `strictKnownMarketplaces`, isn't it?**

Correct. Claude Code 2.1.232 began accepting two friendlier aliases for its marketplace settings, and you have one of the pairings right. The setting `allowedMarketplaces` is an alias for `strictKnownMarketplaces`, and `additionalMarketplaces` is an alias for `extraKnownMarketplaces`.

When reading a settings file, match the words across the pairs: "additional" corresponds to "extra known", and "allowed" corresponds to "strict known". Version 2.1.232 is the release that introduced the alias spellings.